An engineer building a remote job-interview tool needs the candidate's browser to grant access to the camera and microphone, and then needs to see which devices are available, before any tests run.

The Zoom Probe SDK handles this in its second lifecycle step, permissions and devices, as set out by the probe-sdk skill in the Zoom plugin for Claude. The app makes two calls:

```js
requestMediaDevicePermission({ audio: true, video: true })
requestMediaDevices()
```

The first asks for permission, with both `audio` and `video` set to `true`. The second requests the media devices. This step comes after initialization, where `const prober = new Prober()` is created, and before the targeted audio and video diagnostics. In the SDK's architecture, these calls belong to the media APIs part, which covers permissions and devices in the user's browser.